**How the Claude API describes a single role permission**

A permission pairs something a role is granted with the thing it applies to. When a Claude Enterprise organization (the only kind that can use the RBAC Roles API for role-based access control) lists a role's permissions through the List RBAC Role Permissions endpoint, the granted action appears as the string `action` and its target appears as `resource`. A fixed `type` of `"rbac_role_permission"` labels every entry. The entries arrive in the response's `data` array, and their object type is called RBACRolePermission.

```bash
curl https://api.anthropic.com/v1/organizations/rbac_roles/$RBAC_ROLE_ID/permissions \
    -H 'anthropic-version: 2026-10-21' \
    -H "Authorization: Bearer $ANTHROPIC_API_KEY" \
  | jq '.data[] | {type, action, resource}'
```